**Q: Self-delegation works, but every copy is another Claude Opus 5.6 instance skimming web pages. What's the next step on Claude Managed Agents?**

Add a second, cheaper agent to the roster, the list of agents your coordinator can delegate to. Create a worker with `client.beta.agents.create` (beta) on a smaller current-generation model: Claude Haiku 5.5 (`claude-haiku-5-5`), or Claude Sonnet 5.6 when the worker's tasks call for more judgment. Then list its ID beside `self` in the coordinator's `multiagent` block. In Python, with `worker` as the new agent:

```python
"subagents": {"type": "enabled", "predefined_agents": [worker.id, {"type": "self"}],
              "inline_agents": {"type": "disabled"}},
```

Give the worker a narrow `system` prompt and only the tools it needs. It runs on its own model and is billed at that model's rates. The `self` entry remains for a sub-analysis that needs the coordinator's full capability.